At a trade magazine, an editor keeps a folder of reporters' notes and photographed charts. He would like a helper that can consult that folder and also check the open web, and he asks a developer colleague whether any published example covers both.

The colleague points to the research agent in the `claude_agent_sdk` folder of the anthropics/claude-cookbooks repository, an example for the Claude Agent SDK. Its architecture diagram, `research_agent/architecture_diagram.md`, shows exactly two tools. WebSearch is the first. Read, labeled as reading files and images, is the second. In the diagram's Mermaid text, the Tools box branches into the pair:

```
Tools --> WebSearch[WebSearch]
Tools --> Read[Read Files/Images]
```

The two match the editor's two needs. WebSearch covers the web, and Read covers both kinds of material in his folder, since the notes are files and the photographed charts are images.